**Running your own authorization server for a connector**

Your own authorization server lets users of the Claude for M365 add-ins on Bedrock, Vertex AI, Foundry, or an LLM gateway sign in to a connector (remote MCP server) through an identity provider that doesn't meet the add-in's OAuth requirements. It must meet them itself, on the MCP server's origin or a separate one, and any protected-resource metadata the MCP server publishes must name it. The add-in opens its authorization endpoint in the user's browser, which can be redirected to the identity provider. Your server then sends the browser to `https://pivot.claude.ai/auth/gateway-callback` and issues the tokens.